`status` carries the attestation's value on `org_security_control_attestation_updated`, a Security posture activity in the Anthropic Compliance API. An attestation is a person's statement about a security control rather than the result of a check. For that reason, the mapping to Open Cybersecurity Schema Framework (OCSF) 1.6.0 copies `status` unchanged into `entity.data.status` and rules out mapping it to `status_id` or to any pass or fail value.

```json
"entity": { "data": { "status": "completed" } }
```